While reviewing a teammate's pull request for a Unity virtual showroom, Priya stops at the line that hooks up the code meant to run once a visitor has entered the video call. She wonders where that line belongs among the other setup calls. The Zoom plugin in the anthropics/knowledge-work-plugins repository offers a reference: its Unity Session Join Pattern for the Zoom Video SDK attaches the `OnSessionJoin` event handler after initialization and before the join.

```csharp
zoomSdk.Initialize(initParams);
zoomSdk.OnSessionJoin += HandleSessionJoin;

zoomSdk.JoinSession(sessionName, userName, token);
```

An event handler is a method subscribed to an event, and here C#'s `+=` subscribes `HandleSessionJoin` to `OnSessionJoin`. With this placement, the handler is already subscribed at the moment `JoinSession` is called. Priya can check that the subscription sits between `zoomSdk.Initialize(initParams)` and `zoomSdk.JoinSession(sessionName, userName, token)`.